**Q: The triage memo from the ip-legal plugin rated the letter we received as "weak." How much weight does that carry, and has the skill checked the law the sender cited?**

Treat the rating as routing guidance only. On the receive side, the `/ip-legal:cease-desist` skill in Anthropic's claude-for-legal repository does not decide merit definitively. Its triage rating (substantial, debatable, weak or frivolous) is a structured read for routing, and a formal merit opinion lives with counsel. The skill also does not validate the sender's cited law. It flags those citations for you, with `[SME VERIFY: applicability / currency / jurisdiction]` tags in the memo, and it does not autonomously call a claim valid or invalid.